When messages on newer models such as Claude Sonnet 5.5 keep failing in Claude Desktop on 3P, the LLM gateway or provider may be rejecting an `anthropic-beta` value in a way the session can't recover from. The session drops the value and retries after HTTP 400 or 422 and, from version 19.39161.0, after a 403 with the value named in its error message. Other refusals persist until an administrator sets `toolSearchEnabled` to `false` and users quit and reopen the app. The values involved are `thinking-display-updates-2026-08-18`, `thinking-token-count-2026-05-13` and `per-turn-control-2026-07-01`.